`campaign-health-check` is a skill in the XO Medtech plugin for Claude. It summarizes how a single XO Medtech campaign is doing, or how all of them are doing. The summary covers outreach progress, what is overdue, who replied and what to do next. The skill is meant for requests such as a campaign status.